Airtree's marketing team saved two hours a month on reporting with Claude Cowork, according to Jackie Vullinghs, a Partner at the venture capital firm. The team gives Cowork CSV files of results from its platforms. These are used to populate the reporting dashboard and to share a summary of key insights, such as month-over-month comparisons, for the team to discuss.